**Q: Our admin turned the default model back on in our GCP project a couple of minutes ago. I restarted Claude Code right away and it still isn't using it. Is something broken?**

Probably not. At startup on Google Cloud's Agent Platform (formerly Vertex AI), Claude Code checks that your project can invoke the models it plans to run. When a check finds a model your project can't invoke, Claude Code can remember that refusal on your machine for up to a day. After an administrator re-enables a current default model, start Claude Code at least ten minutes after the last check to use the model again.

To stop Claude Code from remembering refusals at all, set this variable (Bash or Zsh):

```bash
export CLAUDE_CODE_SKIP_MODEL_ACCESS_MEMORY=1
```